Inviting someone to a Claude organization that manages Claude Desktop with the Enterprise Admin Console leaves a record at Anthropic containing the invitee's email address and role, and each request to join is kept as well. Names, work emails, group membership, and administrator roles are held as user account data. Anthropic further keeps the IP allowlist, session length, allowed email domains, joining method, single sign-on and SCIM connections, help contact name and email address, and the organization's name and logo, which are among the **Organization settings**.